Files that an MCP tool returns by reference are still reported when the Claude Code CLI has moved the long call to the background. They appear on the call's `"completed"` `TaskNotificationMessage`, under the key `resource_links`. Code that already handles `resourceLinks` on `UserMessage.tool_use_result` will find identical entries and limits here. Two versions matter: Python Agent SDK 0.2.150 or later, and Claude Code v2.1.257 or later. Using the CLI that ships bundled with that SDK version satisfies the Claude Code minimum.